# Changes that raise no error on Claude Sonnet 5.6

Migration problems in Messages API code come in two kinds. A rejected setting produces a 400 error, which tests catch quickly. Other changes let the request succeed while the application behaves differently. Claude Sonnet 5.6 (`claude-sonnet-5-6`) has several of the second kind.

**Effort.** When a request names no effort level, Claude Sonnet 5.6 uses `medium`. Claude Sonnet 5.5, Sonnet 5 and Sonnet 4.6 default to `high`, so code that relied on the default now runs one level lower. Set `high` to hold the earlier level, or compare several levels.

**Image coordinates.** Applications that rescale point or bounding-box coordinates depend on the model's per-image limits. For Claude Sonnet 5.6 these are 2,576 pixels on the long edge and 4,784 visual tokens. Rescaling with the figures for Claude Sonnet 4.6, Sonnet 4.5, Sonnet 4 and Haiku 4.5 (1,568 pixels and 1,568 visual tokens) can produce wrong coordinates, and no error reports it.

**Replayed conversations.** Thinking blocks, the parts of a response that hold the model's reasoning, are tied to an account. Those from Claude Sonnet 5.6 work in the account that produced them or in a linked account. Elsewhere the API drops them, so a stored conversation should be replayed through its original account.

**Cleared tool results.** Context editing can remove old tool results with `clear_tool_uses_20250919`. Claude 5.5 and earlier models are warned before the clearing happens, but Claude Sonnet 5.6 is not, so it might fetch the results a second time. It can also make up the cleared values, as Claude Sonnet 5.5 can. Verify that the agent retains every result it still needs.